**Got `Skill security-check is not in this session's skills allowlist` in my Claude Agent SDK output. Meaning?**

Claude attempted to invoke `security-check`, but you passed a `skills` list to `query()` that doesn't contain that name. The Skill tool, which Claude uses to invoke skills, responds to any unlisted skill with `Skill <name> is not in this session's skills allowlist`.

You have two fixes. One is to add the name so that Claude can choose the skill on its own, as in this TypeScript options object:

```typescript
const options = {
  settingSources: ["user", "project"],
  skills: ["pdf", "docx", "security-check"]
};
```

The other is to dispatch the skill yourself by sending `/security-check` as the prompt, which needs no entry in the list.